**What `usage.list_cost` does not cover**

`usage.list_cost` in the Managed Agents beta API reports what a session or thread really cost at list rates, and it is the figure to use for every real bill. It cannot report a counterfactual, such as what a two-model team's exact workload would have billed with every token at the frontier model's rates. That what-if calls for a rate table from the pricing page, holding input, output and cache-read rates per million tokens (MTok), applied to each thread's token counts.